**Q: I expected our `staggered` Claude Desktop devices to get a version ending in .0, but they got one ending in .1. Wrong release?**

It is most likely the release you expected with a fix included. `staggered` is the slower release channel, and Anthropic aims to move it every Thursday to the newest `stable` release that has been out for at least a week. If Anthropic has fixed something in that release since, `staggered` gets the fixed version, and only the last part of the version number differs.

For example, v19.9903.0 and its fix v19.9903.1 came out on a Thursday, and Anthropic moved `staggered` to v19.9903.1 on the next Thursday.